An IT administrator has asked in the team chat, more than once, that developers approve Claude's actions themselves. Some still let a model do the approving, and he wants a rule that is enforced instead of a request.

The feature they use is Claude Code's auto mode, where a classifier model reviews actions instead of the developer. He can turn it off by setting `disableAutoMode` to `"disable"` in managed settings:

```json
{
  "permissions": {
    "disableAutoMode": "disable"
  }
}
```

Two things change for developers. The `auto` entry disappears from the `Shift+Tab` cycle that switches permission modes in the CLI. A session launched with `--permission-mode auto` starts in Manual mode instead, where Claude Code stops and asks before most actions that edit files, run shell commands, or reach the network.